An orchestra's production team deleted the workspace for last season's tour. Afterwards, the "never in a project" tab of the in-house conversation browser showed cloud conversations that were plainly about that tour.

The tab relies on `claude_project_id` in the Compliance API remote session list (`GET /v1/compliance/apps/sessions/remote`). A `null` there has two possible meanings: the session is not in a project, or the session remained after its project in the new projects experience was deleted. A label such as "no current project" fits both.

When the field has a value, it is the ID of the claude.ai project that the session belongs to, with the prefix `claude_proj_` or, in the new projects experience, `chan_`. The browser should read it from the list, because the transcript response always has `claude_project_id` set to `null`. Access needs Claude Enterprise and the `read:compliance_user_data` scope.